**Entry order in `~/.ssh/config` and Claude Desktop timeouts**

Because `ssh` takes the first value it finds for a host, order matters when you lengthen a timeout for Claude Desktop. A `Host *` entry that sets the timeout would be read first if it sat higher in your computer's `~/.ssh/config`, so the remote machine's own entry must come before it. That entry is called `Host hostname` when you typed `user@hostname` into Desktop's **SSH host** field. Inside it, set `ConnectTimeout` to the new value, and finish by quitting Desktop and opening it again.